**Claude Code won't use my custom agent. How do I find out what's wrong with it?**

*I wrote the agent file, and it seems to be getting ignored. I have several, so I'm not even sure which one is the problem.*

The error message should answer both questions if you're on Claude Code 2.1.359, released January 5, 2027. That version improved the error for a custom agent whose file was skipped. The message began naming the file and giving the reason it was skipped, which points you to the right file among several and tells you what to look at. Should the error you see lack a file name, check your version with `claude --version`.